A latency goal for a Claude application has to say which requests it is about. It might concern the request in the middle of the distribution, where half finish sooner and half later, which is p50. It might concern the slowest tenth of requests, known as p90, or the slowest hundredth, known as p99. The last of these comes with a warning in the `/claude-api latency-optimize` workflow: it is reliable only over many tasks, so a test with a few dozen yields no more than a hint.